A paralegal named Aoife has written a good set of instructions that Claude Cowork follows when formatting case chronologies. She wants to pass it to the whole litigation group, can't find a way to do so, and files a ticket with the firm's administrator.

What she built is a skill, an instruction set that Claude loads dynamically for specialized tasks. Sharing of skills and plugins is governed by two org-level switches, "Skill sharing" and "Share with groups". Both sit on the same Organization settings page as the Publishing setting, which the administrator finds by searching Organization settings for "Publishing". "Share with groups" is off by default, so it is the first thing to check.

The switches are not the whole answer. Where an organization uses custom roles, those roles decide who can share, so the administrator also checks Aoife's role.